**Q: I'm new to Anthropic's claude-for-manufacturing plugin. The intake form has both `inquiry_state` and `bid_decision_state`. Why two status fields?**

They track different axes. The intake form (contract version 7) is the record of a request for quote that the `customer-inquiry-intake` skill emits and the `quote-build` skill consumes. On it, `inquiry_state` says where the inquiry is in its own life: `open`, `stale` after waiting on the customer, or `superseded` by a revision. `bid_decision_state` says whether a human has ruled on it, with the values `draft`, `confirmed` or `declined`. The contract keeps them apart on purpose and warns that confusing them "is how a quiet customer silently becomes a no-bid."